Validating an app manifest, exporting a manifest from an existing app and fetching webhook logs are read-level operations among Zoom's Marketplace APIs. Getting information about an app and getting a user's app requests belong to the same group. These five calls make up the full API list that the Zoom plugin in anthropics/knowledge-work-plugins gives for the classic OAuth scope `marketplace_app:read`, whose description is "View your marketplace app information".